Viktor's flight-booking tool rejects dates in the past, but the AI assistant using it never retries with a better date. His server turns each rejection into a protocol-level failure.

In the Model Context Protocol (MCP), version 2026-07-28, errors that originate from the tool SHOULD be reported inside the `CallToolResult` (the result of `tools/call`) with `isError` set to true, not as an MCP protocol-level error response. Otherwise the LLM cannot see that an error occurred and self-correct. Viktor should return:

```json
{
  "resultType": "complete",
  "content": [
    {
      "type": "text",
      "text": "Invalid departure date: must be in the future. Current date is 08/08/2025."
    }
  ],
  "isError": true
}
```

The explanation now travels in `content`, where the LLM can read it. There are exceptions: errors in finding the tool, a server that does not support tool calls, and other exceptional conditions should still be MCP error responses.